# Approve, deny or block: four connector actions compared

The beta Organization endpoints of the Claude API give an organization several ways to answer members who want a directory connector. A Connector Request holds members' requests for one such connector. A Connector Request Block stops members from asking for it. All paths below start with `/v1/organizations`.

| Action | Call | Effect |
|---|---|---|
| Approve | `POST /connector_requests/{directory_connector_id}/approve` | Enables the connector for the organization and approves every waiting member |
| Deny | `POST /connector_requests/{directory_connector_id}/deny` | Denies every waiting member; with `block`, also blocks the connector |
| Set a block | `POST /connector_request_blocks/{directory_connector_id}` | Blocks the connector for the organization, whether or not anyone asked |
| Delete a block | `DELETE /connector_request_blocks/{directory_connector_id}` | Removes the block so that members can ask again |

**Two routes lead to a block.** The deny call answers an existing Connector Request and blocks the connector only when `block` is used. Set Connector Request Block needs no request at all, so it can act on a directory connector that no member has asked for.

**A block can be lifted.** Delete Connector Request Block uses the same path as the call that sets one. Its stated result is that members can ask for the connector again. Enabling a requested connector is the job of the approve call.

**Blocks can be read back.** `GET /v1/organizations/connector_request_blocks` returns the organization's blocks with the most recently set first, and `GET /v1/organizations/connector_request_blocks/{directory_connector_id}` returns the block for a single directory connector.